**Q: Is it either/or with the Python `EnvironmentWorker`: the built-in toolset or my custom tool? I assumed I'd need a second worker.**

One worker can serve both. In a Claude Managed Agents self-hosted sandbox (beta), the `tools` argument of `EnvironmentWorker` is a factory: a function that receives `env` and returns a list. Unpack the built-in toolset into that list with `*`, then append your own tool:

```python
tools=lambda env: [*beta_agent_toolset_20260401(env), get_order_status],
```

Here `beta_agent_toolset_20260401` comes from `anthropic.lib.tools.agent_toolset`, and `get_order_status` is an async function decorated with `@beta_async_tool`. Keep in mind that a worker answers only what is registered with it, and that the agent needs a `custom` entry in its `tools` with the matching name.